Measuring a message thread on the Claude API requires whole conversations. Each continue, a follow-up call that sends only new messages, needs the ID of the response before it, so the calls form a chain. Run full conversations on an eval or use the application's own timing. Leave prompt caching enabled in both the version with the thread and the version without it.